"Empty output from a Zapier action is broken until proven empty" is a rule in `use-zapier.md`, the build-connector skill's Zapier reference in Anthropic's Small Business plugin. It exists because a disconnected app account, a deprecated trigger or action version and a reached task limit all share one failure signature: nothing errors, and the action just produces nothing. The reference tells Claude to check `inspect_zapier_actions`, or the run history in the case of a Zap (a standing Zapier automation), before reporting "no records."